Nansen's plugin in the Claude marketplace can resolve names. Given something to search for, it finds a token, an entity, an address label, or a domain ending in .eth or .sol. The listing presents this as a step to take "before digging in," so the user identifies the item first and then moves on to analyzing it.